`claude_plugin_security_scan_completed` depends on a scan's status and ignores its verdict. For plugin versions in a Claude Enterprise organization, the Compliance API Activity Feed emits the event when a content scan ends with `status: completed`, whatever the `assessment` says. Its presence therefore shows that the scan finished, not that the version passed. A scan that ends `errored` emits no event.